`/auto-mode-setup`, the Claude Code command that drafts `autoMode.environment` entries describing trusted infrastructure for auto mode's classifier, is available on Pro, Max, Ultra, Team, and Enterprise plans and with a Claude Console API key. Its minimum version depends on how you access Claude Code:

* Pro, Max, Ultra, or Team plan: v2.1.228 or later, or v2.1.233 or later on native Windows
* Enterprise plan or Claude Console API key: v2.1.283 or later